A shift-planning app for cafés asks Claude Opus 4.7 to fill a weekly rota around availability, skills and opening hours. The answers overlook conflicts. The developer has piled paragraph after paragraph of pleading onto the prompt while keeping the fastest setting.

For shallow reasoning on complex problems, the better remedy on Claude Opus 4.7 is raising effort, not prompting around it. Effort is the Claude Messages API's `output_config.effort` field, which determines how many tokens the model spends. Moving from `low` to `high` addresses the cause directly.

If latency forces effort to stay low, replace the pleading with targeted guidance, as in this Python SDK call:

```python
client = anthropic.Anthropic()

response = client.messages.create(
    model="claude-opus-4-7",
    max_tokens=4096,
    messages=[{
        "role": "user",
        "content": "This task involves multistep reasoning. Think carefully before responding. Build next week's rota.",
    }],
    output_config={"effort": "low"},
)
```